`narrative.md` has two layers in its last version, written when an eval hill-climb on a Claude-powered app ends. The final status table stays on top. Beneath it sits an executive summary in four parts: **Recommended change**, **Versus baseline**, **Why trust this** and **What else was tried**. An eval hill-climb is the loop, started with `/claude-api hillclimb`, of running a fixed eval, changing the codebase and running again.